**Decision Guide: Choosing a Skill in NetSuite SuiteSkills**

The NetSuite SuiteSkills plugin in the Claude marketplace includes five skills, each described by the work it is used for: netsuite-suiteskills-customers-sales, netsuite-suiteskills-finance, netsuite-suiteskills-onboarding, netsuite-suiteskills-operations and netsuite-suiteskills-workforce. The questions below separate the three that cover customers, accounting and inventory. The tasks named are examples from each skill's description, not complete lists.

**Does the work concern customers or selling?** That is the territory of netsuite-suiteskills-customers-sales, which is used for Customers & Sales. Its named tasks include Lead Management Assistant, Customer Support Assistant, Customer Service Order Triage, Knowledge Base Quality Assistant and Advanced Pricing Price Rule Review.

**Is it about expenses, bills, cash or financial reports?** Look to netsuite-suiteskills-finance, which is used for Finance and Accounting. Among its tasks are Cash and Liquidity, Expense Close Assistant, Match Vendor Credits to Bills, Finance Controls Review, Financial Statement Review and Executive Financial Reporting.

**Does it involve stock or fulfillment?** The skill for Inventory and Operations is netsuite-suiteskills-operations. It covers, among other tasks, NetSuite Inventory Availability Lookup, Inventory Exceptions Review, Inventory movement insights, Transaction Inventory Impact and Fulfillment performance insights.

Two placements are easy to guess wrong. Advanced Pricing Price Rule Review deals with prices but appears under Customers & Sales, not Finance and Accounting. Customer Service Order Triage mentions orders but also sits in the customers and sales skill, while Fulfillment performance insights is found in the operations skill.